**Q: Which built-in tools does the commerce-agents merchant agent get on Managed Agents? I was also looking for `run_analysis` and can't find it.**

Only one built-in agent tool is enabled: `read`. The Managed Agents platform uses it to load the bodies of the agent's skills.

You can't find `run_analysis` because it is not on the Managed Agents path in anthropics/commerce-agents. The manifest, `merchant-agent/agent.yaml`, declares no such tool, and the system prompt, `system.md`, carries no analysis rule. Besides `read`, the hosted agent has the 18 merchant tools from the `merchant` MCP server and the 4 presentation tools that your portal executes.